**Q: Finance asked me how big the price gap is between the cheapest and most expensive of Anthropic's latest Claude models. Can someone lay out the ladder?**

From the bottom up, the base prices per million tokens (input / output) are:

1. Claude Haiku 5.5: from $0.10 / from $0.50
2. Claude Sonnet 5.6: $2 / $10
3. Claude Opus 5.6: $4 / $20
4. Claude Fable 5.2: $8 / $40

Above Haiku, each step doubles the price. The Haiku figures are "from" prices, so read them as starting points. Requests sent through the Batch API cost 50% less, which puts Claude Fable 5.2 at $4 / $20 and Claude Sonnet 5.6 at $1 / $5 per million tokens when batched.